`zoom_events_file:write` is the Zoom classic OAuth scope described as "zoom events file upload" in the classic scopes reference of the Zoom plugin, found in Anthropic's knowledge-work-plugins repository. Its counterpart `zoom_events_file:write:admin` carries the description "zoom events file upload account level". A scope is a permission that an app requests, and both of these cover Upload events file, Upload events multipart files, and Initiate and complete the multipart file upload.